A school librarian preparing a staff briefing wants to cite research on how people work with Claude, and a colleague asks whether named users show up in that research. The study to point to is Anthropic's AI Fluency Index, an Anthropic Education Report originally published February 23, 2026. It examined 9,830 anonymized conversations on Claude.ai to measure 11 observable behaviors of skilled human-AI collaboration. The conversations were studied with Anthropic's privacy-preserving analysis tool, and no personally identifiable information appears in the analysis. The librarian can answer the colleague with those two points: the study went through a tool built to preserve privacy, and the analysis contains nothing that identifies an individual. The answer covers this particular study of Claude.ai conversations from one week in January 2026.